**Q: What should my MCP server return when the headers disagree with the JSON body, or the method header isn't there at all?**

It returns HTTP 400 with error code `-32001`. MCP SEP-2243 (created 2026-02-04) has Streamable HTTP clients mirror the JSON-RPC `method` into `Mcp-Method` and `params.name` or `params.uri` into `Mcp-Name`. Its conformance tests say a server MUST reject these cases that way:

- `Mcp-Method: tools/call` with `"method": "prompts/get"` in the body
- `Mcp-Name: foo` with `"params": {"name": "bar"}`
- no `Mcp-Method` header, even when the body is valid

Servers MAY still accept header-less requests from older clients when negotiating an older protocol version. SEP-2243 preserves the design as accepted; the current specification and its changelog cover anything changed since.